# Troubleshooting: Invalid `signature` in `thinking` block, bound to a different conversation

**Applies to:** models with preserved thinking (`claude-fable-5-2`, `claude-mythos-5-2`, `claude-fable-5-1`, `claude-mythos-5-1`, `claude-opus-5-6`, `claude-opus-5-5`, `claude-sonnet-5-6`, `claude-sonnet-5-5`, `claude-haiku-5-5`) on the Claude API, Amazon Bedrock (including bedrock-runtime), Claude Platform on AWS, Claude Models on Google Cloud (Anthropic managed and Google managed) and Microsoft Foundry.

**Symptom.** A request fails with a 400 error that begins with a location such as `messages.1.content.0` and states "The block is bound to a different conversation."

**Cause.** The block failed the prefix check on the content preceding it. Something earlier changed after Claude produced the block, or a thinking block between others went missing or was moved.

**Where not to look.** The phrase invites a hunt for mixed-up sessions or users. The check compares neither. It is concerned only with what comes before the block.

**Finding the change.** Read the complete error first, since it can go on to name what differs. To locate the responsible code, update Claude Code:

```text
claude update
```

Then, inside Claude Code in your code's repository, run:

```text
/claude-api preserved-thinking-migration
```

Inspecting the code by hand is also an option.

**Lasting fix.** Make the integration append-only. Stop making the change, because otherwise new conversations can fail the same way, and deliver updates at the end of the conversation. For conversations already under way, continue sending the `system` and `tools` that their last successful request used.

**If the app is not yours.** Start a new conversation and report the error to the app's maintainer.